Cost per commit, annual value and productivity lift are estimated for admins from their organization's Claude Code usage and cost data. An admin can see each formula behind those estimates and can change the inputs that feed it. Anthropic announced the feature on July 2, 2026 as the value tab for Claude Code, located in the Claude Enterprise admin console.